**Q: When an MCP event arrives, does the protocol automatically start a new turn for my agent?**

Not as a protocol rule. SEP-3415, the MCP Events extension (created 2026-10-05), does not prescribe how an event reaches the model and treats it as an application-level concern. What it describes is the handoff: when an event arrives by any delivery mode (webhook, push or poll), the client SDK surfaces it to the agent runtime. What follows depends on the agent framework. Triggering a new agent turn is one possibility. The framework might instead inject the event into the conversation context, or queue it for processing. If you need a particular behavior, it comes from your framework or application.